Priya leads a small team that builds a booking app, and most of their new code now comes from an AI coding agent. She reads what the agent produces, but she worries that a security hole could slip past her on a busy afternoon. She wants a tool aimed at exactly that kind of code.

Semgrep Guardian fits her question. It is a plugin listed in the Claude marketplace on claude.com, and its listing describes its job in one line: "Scans agent-generated code for security vulnerabilities." Agent-generated code means code that an AI agent wrote, which is the code Priya is concerned about. The listing is marked "Anthropic verified."

To look at it, she can open its marketplace page at https://claude.com/marketplace/plugins/semgrep-guardian.